**Q: I'm writing the company announcement for our Claude Enterprise seat change, and I know people will ask why they're being told to sign out and in again. If accounts and sessions carry over, what's the point?**

Accounts and sessions do stay the same when Anthropic converts Standard and Premium seats to the usage-based Claude Enterprise seat. The fresh login serves two purposes: it refreshes the experience, and it makes sure that legacy settings from the Standard and Premium structure are not cached. You could tell staff, "After the migration is complete, log out of Claude and log back in so that old seat settings aren't cached." The request covers the Primary Owner and Owners as well as Users.